# Troubleshooting: a `fallback_credit_token` retry returns a 400 error (Claude API, beta)

**Background.** In the Claude API's beta Create a Message Batch endpoint (`POST /v1/messages/batches`), each request's `params` object can carry an optional `fallback_credit_token`. The value comes from the `stop_details` of an earlier refusal. When the retry presents it, the cache-creation tokens for the prefix that was warm on the refused model are billed at the cache-read rate.

**Symptom.** The retry is rejected with a 400 error.

**Check the redemption conditions first.** A mismatch on any one of these produces a 400:

1. The retry comes from the same organization and the same workspace.
2. The request body is the same, apart from one permitted extension described below.
3. The model is an eligible fallback model.
4. The platform is the same.
5. The retry happens within 5 minutes of the refusal.

**Check the extension.** The one allowed change is the appended-assistant form: a single `assistant` message added to the end of `messages`. Its content is the partial text plus the paired server-tool blocks that were streamed before the refusal. Strip any trailing whitespace from the final text block. Requests that set `output_format` or force `tool_choice` cannot use this form. A model that otherwise disallows assistant-turn prefill is not an obstacle, because the token authorizes that one prefill.

**Read the error text.** If an exact-body retry fails with a 400 saying that the token must be redeemed by continuing the partial response, resend with the appended-assistant form. That form is the only way to redeem a token that was minted in the middle of a server-tool loop when the partial content was continuable.